# Decision guide: tools and networking for a web-researching Managed Agent

The Chat SDK × Claude Managed Agents quickstart (`managed-agents/chat-sdk` in `anthropics/claude-quickstarts`) runs an agent that reads arbitrary, untrusted web pages. Its `skill.md` explains the sandbox choices, which a fork may need to revisit.

**Should bash be on?** Only where a human can approve tool calls. A prompt-injected page, an auto-approved shell and open egress together form an exfiltration path, and this chat UI has no surface for approvals. `setup/create-agent.ts` therefore disables the shell:

```ts
configs: [{ name: "bash", enabled: false }]
```

The brief is produced with web search, web fetch and the file tools. Re-enabling bash calls for the policy below together with a client that answers `user.tool_confirmation`:

```ts
permission_policy: { type: "always_ask" }
```

**Can `repl` be configured separately?** No. `repl` is the toolset's built-in programmatic tool calling, in which the agent writes short scripts that combine the tools already enabled and runs them in the same session sandbox. The names accepted in per-tool `configs` are `bash, edit, glob, grep, read, web_fetch, web_search, write`, and `repl` is not one of them.

**Unrestricted or `limited` networking?** The posture follows what the sandbox contains. This one holds no secrets and no shell, leaving a hostile page nothing to steal or run, so the environment uses unrestricted egress. One risk remains for any web-researching agent: a fetched URL can encode chat content. A fork that handles sensitive conversations should move to `limited` networking with an allowlist.